Core coding rules in one file and detailed per-language guidance in another: this split appears in Anthropic's standard plugin example, in the plugin-dev plugin's plugin-structure skill (repository anthropics/claude-plugins-official). The main skill file closes with a pointer to the longer reference:

```markdown
## Detailed Guidelines

For comprehensive style guides by language, see:
- `references/style-guide.md`
```

That main file is `skills/code-standards/SKILL.md`, and it defines the `code-standards` skill of the fictional `code-quality` plugin.